**Q: My plan is to check my changes for vulnerabilities on my laptop before I commit, while a teammate wants the check in our CI pipeline. Does the Claude Security plugin allow both?**

Both setups work. Scan Changes, one of the three options in the Claude Security plugin for Claude Code, can be run in CI, and it can also be run locally before you commit. This option analyzes a pull request, a single commit, or the changes on a branch. For a local check, run `/claude-security` in your Claude Code session and choose Scan Changes. Your teammate can run the same option in CI. Note that the plugin is in beta.